**Q: How big is the Zoom Docs API? I'm trying to estimate how much I'd need to learn before building against it.**

The Zoom Docs reference in the Zoom plugin from Anthropic's knowledge-work-plugins repository counts 16 endpoint operations. They are spread over 11 path templates, since some paths accept more than one HTTP method, and are grouped under 6 tags. File Management is the largest group with 5 operations, and Collaborator follows with 4. Export, General Access and Import have 2 operations each, and File Uploads has a single one. Those tag counts add up to the total of 16.